**Is Anthropic's MCP prompt converter one message at a time, or a whole list? I've seen both `mcp_message` and `mcpMessages`.**

That depends on the SDK language. The client-side helper converts Model Context Protocol (MCP) prompt messages to Claude API message format. Python `mcp_message(message)`, Go `mcp.ToMessage(message)`, PHP `BetaMcp::message($message)` and Ruby `Anthropic::Mcp.message(message)` take a `message`. TypeScript `mcpMessages(messages)`, C# `BetaMcp.Messages(messages)` and Java `BetaMcp.mcpMessages(messages)` take `messages`.

In Python you loop over the prompt. Here `mcp_client` is an initialized MCP `ClientSession` and `client` is an `AsyncAnthropic` instance:

```python
from anthropic.lib.tools.mcp import mcp_message

prompt = await mcp_client.get_prompt(name="my-prompt")
response = await client.beta.messages.create(
    model="claude-opus-5-6",
    max_tokens=1024,
    messages=[mcp_message(message) for message in prompt.messages],
)
```